**What Claude Code checkpoints restore**

Checkpoints are snapshots that Claude Code takes of the files Claude edits, so that you can restore those files. When something goes wrong, press `Esc` twice to rewind to a previous state, or ask Claude to undo. Two limits apply. Checkpoints only cover file changes, and a restore skips symlinked files and hard-linked files.